**Microsoft Foundry has no setup wizard in Claude Code**

Microsoft Foundry is configured in Claude Code without an interactive setup wizard. This differs from Amazon Bedrock and Google Cloud's Agent Platform, which do have one. For Foundry, you set environment variables yourself, including `CLAUDE_CODE_USE_FOUNDRY=1` and either `ANTHROPIC_FOUNDRY_RESOURCE` or `ANTHROPIC_FOUNDRY_BASE_URL`, and then run `claude` from the project directory. Claude Code reads those variables from the environment.